**Q: We run Claude Desktop against our own provider with custom model IDs. The shortcuts "opus" and "sonnet" point at standard names that our provider doesn't route. How do I map them to our IDs?**

Tag your models with their tier. Claude Desktop v1.13576.0 (2026-06-16) added two fields, `anthropicFamilyTier` and `isFamilyDefault`, to the entries in the managed `inferenceModels` setting on third-party (3P) deployments.

For each model that you configure, you mark the Claude tier that it stands in for. Tier shortcuts such as opus and sonnet then resolve to your configured model IDs. Without the tags, those shortcuts resolve to the canonical model names, which your provider may not route, and that matches the problem you describe.